A linked workspace, in Enterprise Frontier Safeguards (EFS) on Claude Platform, is the route for a customer who holds their own storage bucket. The platform that serves this customer sends their Claude API requests through the customer's linked workspace. The other arrangement is a customer whose bucket the platform itself holds, and those requests go through the platform's workspace with EFS on. In both arrangements the customer's user profile ID travels in the `anthropic-user-profile-id` header.